Consider a Claude API list view where a user flips from descending to ascending results. The cursor saved from the `desc` listing cannot be carried into the `asc` listing, since a cursor is valid only with the `order` value that it was created with. This applies to list endpoints that support sorting. The cursor itself is an opaque value handed back by an earlier response, and it is passed to the API in the `page` query parameter.